The Summary tab of the TRES Finance Ledger Reconciliation report contains 12 attribute rows, and the tres-report-analyzer playbook for Claude Code tells Claude to read all of them. The key row is Check. When the Running check and the Historical check are both zero, the organization is fully reconciled. From this tab Claude reports three things: the total Running Fiat closing balance, the total Historical Fiat closing balance, and whether the check passes.